# Tool Definitions in the MCP Python SDK

The Model Context Protocol (MCP) is an open standard, and its project publishes official SDKs in several programming languages for building both servers and clients. Python is one of those languages. An MCP server offers tools, and each tool needs a JSON schema that describes its parameters.

Writing such schemas by hand once took dozens of lines per tool. The MCP Python SDK removes that work in four ways: it creates servers with minimal boilerplate, it lets developers define tools with decorators, it generates JSON schemas from Python function signatures, and it handles type validation and error handling.

The central piece is the `@mcp.tool` decorator. It draws on the function's type hints and on pydantic `Field` descriptions, and from them it builds the tool schema that Claude can understand and use. The following example is written for version 1 of the SDK, where `mcp` is a `FastMCP` server and `docs` is an in-memory dictionary that maps document IDs to content strings:

```python
@mcp.tool(
    name="read_doc_contents",
    description="Read the contents of a document and return it as a string."
)
def read_document(
    doc_id: str = Field(description="Id of the document to read")
):
    if doc_id not in docs:
        raise ValueError(f"Doc with id {doc_id} not found")

    return docs[doc_id]
```

Each part contributes something different. The decorator's `name` and `description` identify the tool and state its purpose. The hint `str` gives the type of `doc_id`, and the `Field` description explains what the parameter means. The tool's name is set in the decorator and need not match the function: here the tool is `read_doc_contents` while the Python function is `read_document`.